After weeks of trials with named testers, the maker of a podcast show-notes generator wants to open it to every eligible customer. The route is publishing its Linked billing app, the Claude Platform OAuth (beta) app through which customers' organizations pay for requests billed to them. Someone with the Admin role does this in the Claude Console:

1. Save pending edits on the app's tabs, since unsaved changes block publishing, and click **Submit for review**.
2. If **Prove your domain** appears, add the TXT record at the DNS provider, click **Check**, and click **Continue** when the domain shows **Proven**.
3. If **Include your connectors** appears, read the rules for submitting connectors with the review before selecting any.
4. Select the terms checkbox if shown. The dialog says Linked Billing Terms, meaning the Linked Billing Beta Terms.
5. Click **Submit for review** again.